The Invoices section is where an organization owner gets the invoice or receipt for a Claude Team plan payment. The steps are:

1. Find the Invoices section.
2. Click "View" next to the invoice to open.
3. Wait for a new Stripe tab to open.
4. Click "Download invoice."